`doc-schema`, the data-shape block in the html-plan plugin from Anthropic's claude-plugins-community repository, can cite a shape that already exists: `src="path" lines="a-b"` fills the block from the file. Adding the `diff` attribute marks a change, with `+` on added lines, `-` on removed lines and a leading space on every other line. The reader can comment on a line and can press **Edit**, and an edit comes back as a diff.

```html
<doc-schema id="table" lang="sql" diff title="scheduled_messages">
<script type="text/plain">
 CREATE TABLE scheduled_messages (
   id       uuid PRIMARY KEY,
-  state    text NOT NULL,
+  status   text NOT NULL CHECK (status IN ('scheduled','sent','failed')),
   send_at  timestamptz NOT NULL
 );
</script>
</doc-schema>
```